After a reorganization, a university administrator's dashboard shows a row with a blank team label, and its history no longer lines up with earlier months. The dashboard reads grouped rows from the Claude API's List User Activity endpoint, `GET /v1/organizations/analytics/users` with `group_by[]=rbac_group_id`, and stores them by team name. The endpoint requires a Claude Enterprise plan and an API key with the `read:analytics` scope.

The label comes from `rbac_group_name`, the resolved display name of the RBAC group. It accompanies `rbac_group_id` when name resolution is available, and it is null if the group has been deleted or its name could not be resolved. The fix is to key stored rows on `rbac_group_id`, which remains the stable key, and to use `rbac_group_name` only for display, showing the id when the name is null.